**Troubleshooting: streamed Claude tool input fails to parse**

*Symptom.* Your client streams from the Claude Messages API, concatenates the `partial_json` fragments of a tool call, and gets a parse error such as Python's `json.JSONDecodeError`.

*Cause 1: the fragments were never validated.* If the tool sets `eager_input_streaming` to `true`, it uses fine-grained tool streaming. You collect fragments exactly as in standard tool-use streaming, but the server passes them along unchecked. Invalid JSON is therefore a possible result, and the parse has to be guarded so that the error is caught.

*Cause 2: the response ran out of tokens.* Read the stop reason. A response that stops at `max_tokens` may have been cut partway through a parameter. Either retry with a higher `max_tokens` or repair what you received.

*Reporting the failure.* A tool cannot run on invalid or incomplete input, so tell Claude what happened. Put the raw text under the key `INVALID_JSON`, serialize that object to a string, and send it in a tool result marked as an error:

```json
{
  "type": "tool_result",
  "tool_use_id": "toolu_01A09q90qw90lq917835lq9",
  "is_error": true,
  "content": "{\"INVALID_JSON\": \"<the unparseable input you received>\"}"
}
```

*Exception.* A call to a strict tool can leave its block open with the input cut short. No `INVALID_JSON` result belongs to such a call. Omit the call from the next request that you send.